The `Workspace limit reached` error belongs to workspace creation on Claude Platform. It arrives with status `400` and signals that the organization already holds its maximum number of workspaces, the units that organize API usage within an organization. That maximum is 1,000 by default, counted without archived workspaces and without the default workspace. The route to a higher number is to contact the organization's account team.